**When `client.join()` throws in the Zoom Video SDK for Web, I can tell the failures apart by looking at `error.reason`, can't I?**

Yes, that is how the example handler in the partner-built Zoom plugin's video-sdk/web skill (Anthropic's knowledge-work-plugins repository) does it. It wraps the join in try/catch and tests `error.reason?.includes()` against three substrings. A match on `'signature'` means regenerate the signature and retry, `'Session'` means show "Waiting for host..." and poll, and `'Permission'` means guide the user to enable permissions.

```javascript
try {
  await client.join(topic, signature, userName, password);
} catch (error) {
  if (error.reason?.includes('signature')) {
    // Regenerate signature and retry
  } else if (error.reason?.includes('Session')) {
    // Show "Waiting for host..." and poll
  } else if (error.reason?.includes('Permission')) {
    // Guide user to enable permissions
  }
  console.error('Join failed:', error);
}
```